IP allowlisting is a beta security feature for Claude Platform and Claude Enterprise organizations. It protects an organization by accepting covered requests only when they come from specific IP ranges that the organization trusts. If an API key leaks, an attacker has a much harder time using it, because requests from other addresses are denied. This can prevent data leaks and reduce the likelihood that the organization is charged for abusive use.